`budget_reached` marks a Claude Managed Agents (beta) session that is paused at its session budget, and it changes how `user.interrupt` behaves. Ordinarily that event marks the active outcome (a rubric-graded goal) as `interrupted` and leaves the session `idle`. During the budget pause, the interrupt is accepted but ignored. The outcome remains active and is not given the `interrupted` result, so a client cannot treat acceptance of the event as evidence that the outcome ended.